**Q: I assumed the Vaisala Xweather plugin had just one forecast tool that returns everything. Is that how it works?**

No, the forecast side is split across four tools. The Vaisala Xweather listing in the Claude marketplace names these:

```
xweather_get_forecast_weather
xweather_get_forecast_airquality
xweather_get_forecast_hail_threats
xweather_get_forecast_precipitation_timing
```

The first, `xweather_get_forecast_weather`, is the general weather forecast tool you probably had in mind. The other three are named for narrower subjects: forecast air quality, forecast hail threats and forecast precipitation timing. Each of the four begins with `xweather_get_forecast_`, which makes them easy to tell apart from the plugin's current and historical tools.